Some workloads consist of a very large number of calls where each answer must arrive quickly and cost little. Tagging product reviews by topic is classification, choosing which handler gets a request is routing, and pulling dates out of invoices is extraction. For these, and for tasks delegated to sub-agents, the Claude API model that fits is Claude Haiku 5.5. It took over from Claude Haiku 4.5 as the current Haiku, and a user who simply says "Haiku" should get this version.